Until now, the bookkeeping assistant built by a two-person team has run under a single catch-all role. They want to split it: the app sets up and edits the containers that hold logins for third-party services, and only an admin retires them. On Claude Platform on AWS those containers are vaults, and AWS IAM gives each vault route an action prefixed with `aws-external-anthropic:`.

For the app role:

- `CreateVault` authorizes `POST /v1/vaults`.
- `ListVaults` authorizes `GET /v1/vaults`.
- `GetVault` authorizes `GET /v1/vaults/{id}`.
- `UpdateVault` authorizes `POST /v1/vaults/{id}`.

For the admin role:

- `ArchiveVault` authorizes `POST /v1/vaults/{id}/archive`.
- `DeleteVault` authorizes `DELETE /v1/vaults/{id}`.

The split protects whole vaults only. `UpdateVault` also covers creating, updating, archiving and deleting the individual credentials inside a vault, so the app role can still remove those.